`state_changes` is where download events are reported in the Claude API's browser use tool (`browser_toolset_20260801`). The field belongs to `browser_state`, the content block in which your application describes its tabs and the side effects of a call. The API renders download entries into text for Claude. While doing so, it quotes and escapes each entry's `url`, `path`, and `error` the same way it treats tab titles. That formatting does not make the values trustworthy: they become text Claude reads, so handle all three as untrusted content.